Whether a team will give Claude code work decides one step of Claude Tag setup. If people expect Claude to work on branches, open pull requests, review code, or follow up on CI, an admin has to configure GitHub access, which runs through the Claude GitHub App. When no team has such plans, Claude Tag's GitHub access isn't required.